**Q: I'm building onboarding that gives each new hire a Zoom account and puts their first meeting on the calendar. Does Claude's Zoom plugin have anything on this?**

Yes. The Zoom plugin in the anthropics/knowledge-work-plugins GitHub repository, under `partner-built/zoom-plugin`, includes a use-case guide called "User and Meeting Creation Chain". The file is `skills/general/use-cases/user-and-meeting-creation.md`.

It describes what it calls a common provisioning pattern, made of three moves in a fixed order: create a new Zoom user through the REST API, wait for that user to be activated, and then create a meeting for that user. The guide says the pattern requires understanding user states and proper sequencing, which is why the activation wait sits between the two creation calls.